# Code review: a gateway verifier for Claude Tag tokens

A pull request adds verification for the identity tokens (signed JWTs) that Claude Tag sends to a self-run gateway through Federated agent access. The logic, in pseudocode:

```text
key = hard-coded public key
require signature valid with key
require iss starts with "https://identity.anthropic.com"
require typ == "oauth-wag+jwt"
reject if jti was seen before
allow request
```

**Line 1.** Claude Tag signing keys rotate, so a pinned key will eventually fail. Select the key from the JSON Web Key Set (JWKS) by the `kid` header, and refetch the set on an unfamiliar `kid` before rejecting. Most JWKS libraries do this by default.

**Line 3.** Compare `iss` exactly with `https://identity.anthropic.com/agents`, path included.

**Line 4.** A gateway receives `typ` `JWT`, as do AWS and Google Cloud. Only an authorization server can receive `oauth-wag+jwt`, and it should accept `JWT` too, because the value depends on the organization.

**Line 5.** Remove this check. Claude reuses a token for a session's requests to the same gateway for about five minutes, or until the gateway answers 401 to it (current behavior, which may change). A repeated `jti` is normal and is not a replay. New values also appear often, since a busy session can hold many tokens at once.

**Line 6, blocking.** Nothing here identifies our organization. One issuer serves every Claude Tag organization, so the signature and issuer show only that Anthropic issued the token. Check `sub` or the `tenant` claim. The subject names one agent in one organization:

```text
wimse://identity.anthropic.com/org/<your organization ID>/agent/<agent ID>
```

Organization IDs begin with `org_` and agent IDs with `cagt_`. Both consist of letters, digits, `_`, and `-`, so neither holds a `/` or `:`.